The shared company profile used by the plugins in Anthropic's claude-for-legal repository holds nine kinds of information: practice setting, company name, industry, what the company sells, size, jurisdictions, regulators, risk appetite and escalation names. When the profile exists, the litigation-legal plugin's `/cold-start-interview` setup skill is told not to ask for these again. Questions that are specific to a plugin, such as playbook positions, review framework, house style and supervision model, are kept per plugin instead of in the shared file.